**How to build a content calendar with the campaign-plan method**

Anthropic's marketing plugin, designed primarily for Cowork and also working in Claude Code, includes the campaign-plan skill. The plugin installs with two commands:

```bash
claude plugin marketplace add anthropics/knowledge-work-plugins
claude plugin install marketing@knowledge-work-plugins
```

Running `/campaign-plan` produces a campaign brief with a content calendar. The skill lays out six steps for planning that calendar.

1. Start with milestones. These are the campaign launch, event dates, product releases and seasonal moments.
2. Work backward. Ask what needs to be live and when, and what the production lead time is.
3. Map content to funnel stages, so that awareness, consideration and conversion are all covered.
4. Batch by theme. Related pieces are grouped into weekly or bi-weekly themes.
5. Balance channels. The plan should not over-index on one channel, and the audience should see the campaign across touchpoints.
6. Build in flexibility by leaving 20% of calendar slots open for reactive or opportunistic content.

To decide how often each channel publishes, use the skill's cadence guidelines. A blog runs 1-4 posts per week, depending on team size and goals. An email newsletter goes out weekly or bi-weekly for most audiences. Social media takes 3-7 posts per week per platform, a range that varies by platform. Paid campaigns run continuously during the campaign window, with creative refreshed every 2-4 weeks. Webinars are monthly or quarterly, depending on resources.

As an illustration of the last step, a calendar that adds up to 40 slots would have 32 assigned in advance and 8 held open.